One question, one answer: anyone writing a test of how well an LLM works with an MCP server should design each question so that only a single, clear answer fits it. That answer also needs to be something the LLM can derive by using the tools the MCP server provides. Both points make up the "clear and unambiguous" answer rule in the evaluation guide of the mcp-builder skill, which Anthropic publishes in its anthropics/skills repository.